# Timeline of INC-2002, a fictional incident thread in oncall-kit

Anthropic's `oncall-kit` GitHub repository includes a file at `test-fixtures/corpus/threads/INC-2002.md`. Its heading reads "INC-2002 — 2026-05-07 (FICTIONAL — test fixture)". The thread is written like a conversation in a team's incident channel, but nothing in it happened. The responder, Priya Shah, the date and the outage are all sample data.

The invented incident concerns continuous integration (CI), the automated testing of code changes. It unfolds in this order:

1. **Alert.** At 12:24 on 2026-05-07, alerts-bot reports `ci-failure-rate` firing and points to #ci-alerts.
2. **Acknowledgement.** The responder replies "on it."
3. **Scoping.** The responder compares the failure rate by pipeline over six hours with the previous day, using this query:

   ```
   sum(ci.test.failures) by (pipeline)
   ```

4. **Timeline check.** The releases feed is reviewed, along with merges to `ci/` paths in the last two hours.
5. **Log reading.** One full failure log is pulled from the log store, and the responder describes "reading it honestly, not just the summary."
6. **Root cause.** A runner image update broke an environment variable, and failures appeared across all pipelines.
7. **Fix.** The previous image is pinned.
8. **Resolution.** A message marked +41m reports that metrics are back to baseline, and the incident is resolved at that point.

Three investigative steps come before any cause is named, and the incident stays open after the fix until the metrics have recovered.